**So the agent starts a big job in the background, and then... I just wait in the dark? I'd like to show users some status. What does Claude Managed Agents send about these runs?**

You are kept informed through events. When an agent uses dynamic workflows, which run many agents in phases as a background workflow run, Claude Managed Agents reports on the run with `workflow_run.*` events. The asterisk stands for a family of event types that share the `workflow_run.` prefix, so that prefix is what your status code should match on.

Sessions stream their events back to you, and the primary way to receive agent output in real time is `GET /v1/sessions/{id}/events/stream`.